**Code review: teammate marks jobs complete on `session.status_idle` without reading the stop reason** *He argues that zero open workflow runs plus an idle equals finished. This is Claude Managed Agents (beta) with dynamic workflows. Is he right?*

He isn't. After a run's `workflow_run.status_ended`, the agent still has to read the run's ending notice, which the server sends off the stream, and take a turn on it. Idles whose stop reason is `requires_action`, `budget_reached` or `retries_exhausted` say nothing about whether the agent has read that notice, so none of them marks the work as done.

Only `end_turn` carries that guarantee, because the session withholds it until the notice has been read. Require `end_turn` with no run open, and don't count an idle caused by your own request, such as an interrupt.